**We run Idira SWA and I'd rather not run spiffe-helper at all. Can the Anthropic SDK get the identity token without a file?**

Yes, through a token provider. That is a function you pass to the Anthropic SDK, and it fetches the JWT-SVID (the short-lived token carrying your workload's SPIFFE ID) from the Secure Workload Access (SWA) Agent. The JWT-SVID stays in memory, and Workload Identity Federation exchanges it for an Anthropic access token.

Check two constraints before you switch. The provider depends on a third-party SPIFFE library to talk to the agent, and this option doesn't exist in every language. Python has it, using the `spiffe` package. If your language isn't covered, use the file-based setup, in which spiffe-helper keeps a current JWT-SVID in a file for the SDK to read.